Every time Mei changes an encryption key for a user profile, her tool first collects all the existing bucket settings and sends them along, because she fears that anything missing from the request will be wiped.

That workaround is unnecessary with Update Google-Managed Data Controls, the Claude API beta endpoint at `POST /v1/user_profiles/{user_profile_id}/providers/google/data_controls`. It applies a partial update, so any control or region absent from the request keeps its current setting. The body accepts `cmek` for the customer-managed encryption key control, `storage` for the customer-owned storage control, or the two together.

Mei can send only the key change:

```json
{
  "cmek": {
    "type": "enabled",
    "external_key_ids": {"us": "ekey_01SDCCSbTxrXDpWc1phhtcfK"}
  }
}
```

This request has no `storage` object, so the buckets are untouched. Keys for regions other than `us` also stay the same.